Rosa leads a small web team, and she keeps seeing new features arrive half-thought-out: written quickly, disconnected from how the rest of the application works, and barely checked. She wants one tool that covers the whole path from studying the code to reviewing the result.

Feature Dev is a plugin listed in the Claude marketplace at claude.com/marketplace/plugins/feature-dev. The listing describes it as a "comprehensive feature development workflow with specialized agents for codebase exploration, architecture design, and quality review." Those three jobs match Rosa's complaints: one agent learns the existing code, another plans how the new work should be built, and a third checks its quality. Her developers start it by running `/feature-dev` with a description of the feature, and the plugin leads them through the process from there.